**Decision guide: does the Loops plugin for Claude cover your task?**

Anyone who uses Loops and is considering its plugin for Claude can check a planned task against what the plugin's Claude marketplace listing claims. These questions follow that listing, found at claude.com/marketplace/plugins/loops.

*Does the task involve contacts or mailing lists?* Managing both is among the activities that the listing names for the plugin.

*Is the job to send transactional emails or to work with events?* The listing names each of these as something a user can do from inside Claude.

*Is it some other Loops task?* The test is whether the Loops API (application programming interface) offers it. Beyond the named activities, the listing says that users can "access everything else available through the Loops API."

*Is staying in Claude the aim?* That is the use the listing describes. Its tagline is "Run Loops with Claude", and its description opens with "Work with Loops without leaving Claude." The method it gives is to tell Claude what you want done.

*Which tools come with the plugin?* There are four, named `describe`, `execute`, `search` and `teams`. The listing shows these names under a Tools heading and does not explain them individually, so its description of tasks is the part of the page to match a task against.

A user whose task fits can follow the listing's "Add to Claude" link.